**House rules for editing `_state.json`**

Our team uses `/claude-api hillclimb` to improve a Claude-powered app round by round against a fixed eval. `_state.json` holds the loop's state and the report's configuration. These rules cover three parts of it.

**Rule 1: state each metric's direction when smaller wins.** Add `"better": "lower"` to that metric's entry. The `metrics` list is optional, and without it the report infers metrics from the union of keys found in the result rows' grades. We declare ours so that the kind and direction are explicit.

```json
"metrics": [
  {"id": "pass", "kind": "binary", "label": "Pass"},
  {"id": "quality", "kind": "judge"},
  {"id": "verbosity", "kind": "float", "better": "lower"}
]
```

**Rule 2: put custom rates under `prices`.**

```json
"prices": {"my-custom-model": {"in": 2.0, "out": 8.0}}
```

The status table posted after each round shows `$/run` and `spend`, and both come from the `cost_usd` of individual rows in `results.jsonl`. The full report viewer derives that value if it is on disk. Otherwise whoever reports the round computes it per row from current model prices, with cache writes charged at 1.25× input.

**Rule 3: never hand-edit `harness_sha`.** The harness is the eval's own code, listed by path:

```json
"harness_paths": ["eval/run-eval.mjs", "eval/grade.mjs"]
```

`harness_sha` has a single author, the eval runner, which writes it on `--approve-harness`. A change that alters the value by any other route gets sent back in review.